**Goals behind the P/R/O/M buckets**

The four P/R/O/M buckets (Pedagogy, Rigor, Output/Formatting and Model Scaffolding) used in the evals of Anthropic's k12-teacher-skills repository reflect two paired goals. The first is quality, which asks whether the output reflects strong pedagogy and appropriate rigor. The second is usability, which asks whether the output is formatted and scaffolded in a way that a real teacher can actually use.